`<thinking>` tags, along with other internal XML tags, can show up in the visible response of Claude Opus 5 when thinking is disabled. Certain system prompts make this worse. A rule that instructs the model not to think, or not to reason, increases the tag leakage and should be removed. The primary mitigation is to keep thinking enabled and lower the effort level to manage token cost.